**When file downloads joined the MCP file upload effort**

On 2026-10-21, file downloads became a secondary scope item for a Model Context Protocol (MCP) group whose main mission is declaring file inputs, with upload work keeping priority. That addition came about six months after the group's initial charter, which carried the date 2026-04-23. The group in question is the MCP File Uploads Working Group.